Activation writes a check outcome and time for your Amazon S3 bucket in the Enterprise Frontier Safeguards beta. So does passing Anthropic's check before the bucket is attached as `safeguards_storage`, and, on Claude Platform, a daily check that reaches a result. When a day's check ends without a result, the earlier values remain, so a bucket that has broken can still be recorded as passing. The Admin API holds these values in `healthy` and `last_checked_at`.